**How do I stop people from running Claude Code on their own laptops through Claude Desktop?**

Those are called local sessions: Claude Desktop runs Claude Code on the user's own computer. To turn them off, set `disableDesktopLocalSessions` to `true` in Claude Code's managed settings on each user's computer:

```json
{
  "disableDesktopLocalSessions": true
}
```

The value has to be the JSON Boolean `true`. With the key applied, Claude Desktop also refuses an SSH connection that points back to the user's own computer. The key needs Claude Desktop v1.37937.0 or later, and these steps are for users who sign in to Desktop with a Claude account. It doesn't block the Claude Code CLI on that computer.